**Building a comprehensive view of a topic with Claude**

A broad picture of a subject, such as the latest developments in quantum computing, calls for material from several places. A user can ask Claude for multiple sources, and it can collect what they say and combine it into one overview. The capability belongs to web search, the internet lookup feature of the Claude apps, which runs on supported models like Sonnet 5, Opus 4.6 and Haiku 4.5. A Team or Enterprise workspace must have the feature enabled by its Owner or Primary Owner beforehand.